**I have a toolset ready. How do I turn it into a coding agent on Claude Opus?**

*Hi all! I've built my `toolset` value in Rust and want a Managed Agents agent called "Coding Assistant" running `claude-opus-5-6`. What does the actual call look like?*

Build `AgentCreateParams`, attach the system prompt and your toolset, and pass it to the beta `agents().create` method:

```rust
let params = AgentCreateParams::builder()
    .name("Coding Assistant")
    .model("claude-opus-5-6")
    .build()
    .system("You are a helpful coding assistant.")
    .add_tool(toolset);
let agent_id = client.beta().agents().create(params).await?.id;
```

Here `toolset` is a `BetaManagedAgentsAgentToolset20260401Params`, and `AgentCreateParams` is imported from `anthropic::types::beta::agents`. The agent persists, so run this during setup and store `agent_id`. Defining it as a version-controlled file synced with `ant apply` is the recommended alternative.